**Q: Reviewing a pull request that sets compaction `instructions` to "Keep the summary brief." on our Claude API agent. Harmless tweak?**

Ask for changes. Compaction summarizes the conversation on the server and continues from the summary, using a default summarization prompt. A custom `instructions` string replaces that default instead of being appended to it. With this change, "Keep the summary brief." becomes the whole summarization prompt, and nothing in it asks for the task-critical state that the default would have kept.

Either omit `instructions` and use the default, or write a complete prompt that names what has to survive. For a coding agent, that could be the goal, the decisions made so far and the work still open, followed by the request for brevity.